**Q: How do the Nakama agents stay current on product and pricing changes?**

Through a morning brief. The Nakama is the fleet of agents that Shahboz Ibragimov, a business development representative on Anthropic's Japan team, runs on Claude Managed Agents (beta). As he described it on October 16, 2026, Claude posts a morning brief of product and pricing updates. The Nakama's coordinator, the agent that acts as the fleet's operations manager, picks up that brief and writes the necessary changes into the shared knowledge base. That knowledge base is a memory store that every agent in the fleet reads and writes.